**Troubleshooting: turning on EFS for a workspace already linked to a customer**

These entries apply to Enterprise Frontier Safeguards (EFS) on Claude Platform when the customer supplies their own bucket and key. That setup spans the customer's bucket, their key, and a linked workspace, meaning a workspace tied to one customer's user profile. When something stalls, work out which of the three is involved.

**EFS can't be turned on for the workspace.** Check whether the workspace is on Legacy zero data retention (Legacy ZDR), which rules EFS out. Create a new linked workspace for the customer and move their traffic to it.

**The attach request returns `baa_confirmation_required`.** Create a new linked workspace in the Claude Console instead of continuing with the existing one.

**It's unclear what the attach request should contain.** Call the Admin API with a credential that can attach storage. In one request, attach the bucket, turn off Anthropic Human Review, and set `transcripts_storage` to the same bucket as `safeguards_storage`. The Java and PHP SDKs spell those fields `transcriptsStorage` and `safeguardsStorage`, while C# and Go use `TranscriptsStorage` and `SafeguardsStorage`.

**The bucket is attached but the customer's key isn't.** Attaching the key in a later request is allowed. However, a customer who uses a key must have it attached before any request goes through the workspace, and test requests count.

**You can't tell which buckets the customer has registered.** Call `GET /v1/organizations/external_storage` and filter with `user_profile_ids[]`, which takes at most 10 IDs. The Admin API's term for these buckets is External Storage.

**The workspace already carries traffic.** Before attaching anything, review what turning on EFS changes, and also when and where Access Transparency turns on.